The "command center" described on Anthropic's Claude Platform page has analytics and controls built in and covers four areas. Build is for prototyping prompts, uploading skills and files, and configuring agents. Deploy runs agents on hosted environments with vaults and memory. Monitor tracks usage, cost, caching, and rate limits by model and by API key. Manage controls API keys, members, token limits, and security per workspace.